**A collector named only in server-managed settings**

When server-managed settings are the sole place that names a telemetry collector, most Claude Code sessions on a Max, Pro or Free plan no longer send data to it. This began with Claude Code 2.1.359 on January 5, 2027. The data in question is Claude Code's OpenTelemetry export.